A `file` resource in Claude Managed Agents (beta) mounts a file uploaded through the Files API into a session, and the mount is read-only. The agent can read the file but cannot change it in place, so it writes any modified version to a new path. The agent's working directory is a separate location from the mounted inputs and defaults to `/workspace`.